**Do I have to remember a slash command to get an independent review in Claude Code, or can I just ask for one?**

You can ask in plain words, and Claude can start the same review that `/code-review` runs: a check of the change in a clean context, with none of your session's history. A request like this works:

```
Review the changes you just made. Report problems; don't fix anything yet.
```

Pay attention to how Claude responds. If it answers inline in the conversation instead of starting a review, run the command yourself:

```
/code-review
```

A review runs in the background, and its findings arrive in the conversation when it finishes.